**Is there an actual rulebook for how things get dropped from the Model Context Protocol, or do maintainers just decide?**

There is a written policy, called Feature Lifecycle and Deprecation. It defines how a feature of the Model Context Protocol (MCP) specification is first deprecated and later removed, and it sets out the obligations that follow for MCP SDKs. The policy was adopted by SEP-2596. A SEP is a Specification Enhancement Proposal. The policy can itself be revised, and a Process SEP is the way to change it. Under it, each feature moves through the Active, Deprecated, and Removed states on a timeline that implementers can plan against.